**Some customers keep standard retention, and a check decides which**

Not every customer of a product built on Claude can be moved to zero data retention (ZDR). Where a model is one of the certain models that the rule covers, customers who lack eligibility must remain on standard data retention. Sorting your customers (end customers, in Claude Platform's terms) into those two groups has to happen before any ZDR offer goes out, and that sorting is the end-customer eligibility check.